Holding the model, the prompt and `max_tokens=16000` constant leaves one variable to explain differences between calls. The Python SDK code below does this on claude-opus-5-6, timing every Claude Messages API request and printing one line of token counts and seconds per level:

```python
import time
import anthropic

client = anthropic.Anthropic()
prompt = "Replace this text with a real request from your app."

for effort in ("low", "medium", "high", "xhigh", "max"):
    started = time.monotonic()
    response = client.messages.create(
        model="claude-opus-5-6",
        max_tokens=16000,
        output_config={"effort": effort},
        messages=[{"role": "user", "content": prompt}],
    )
    seconds = time.monotonic() - started
    details = response.usage.output_tokens_details
    thinking = details.thinking_tokens if details else 0
    output = response.usage.output_tokens
    print(f"{effort}: {output} output, {thinking} thinking, {seconds:.1f}s")
```

The variable is effort, which sets the tokens spent per response, and the loop is an effort sweep. Levels differ by model, so unsupported ones come out first.